An owner who asks "how much should I set aside," says "get my books ready for my accountant," or mentions "quarterly taxes," "estimated tax payment," "1099s," "1099-NEC," "W-9s" or "year-end tax prep" is using wording that Anthropic's small-business plugin treats as a trigger. Hints of an approaching tax deadline count too, as do net profit or year-to-date income questions that sound worried about a tax bill. The skill they trigger is tax-prep. There is one exception: stating that the books for the period are closed already sends the request straight to tax-season-organizer.